**Arguments and return values of `NewBetaToolFromJSONSchema`**

`NewBetaToolFromJSONSchema`, from the Anthropic Go SDK's `toolrunner` package, takes three arguments in order: the tool's name, its description, and a handler function. The handler receives a `context.Context` and a typed input struct. The call gives back two values, a tool for the beta tool runner and an error.

```go
type GetWeatherInput struct {
    City string `json:"city" jsonschema:"required,description=The city name"`
}

weatherTool, err := toolrunner.NewBetaToolFromJSONSchema(
    "get_weather",
    "Get current weather for a city",
    func(ctx context.Context, input GetWeatherInput) (anthropic.BetaToolResultBlockParamContentUnion, error) {
        return anthropic.BetaToolResultBlockParamContentUnion{
            OfText: &anthropic.BetaTextBlockParam{
                Text: fmt.Sprintf("The weather in %s is sunny, 72°F", input.City),
            },
        }, nil
    },
)
if err != nil {
    log.Fatal(err)
}
```